`body=b"raw payload"` was a working way to send raw `bytes` through the low-level request methods of the `anthropic` Python SDK 0.x. Version 1.x breaks it, since `body=` is now always JSON-serialised. The bytes move to `content=`, and the `cast_to` value changes from `httpx.Response` to `httpx2.Response`, as the SDK's HTTP layer is now `httpx2`.

```python
# 0.x
client.post("/v1/example", body=b"raw payload", cast_to=httpx.Response)

# 1.x
client.post("/v1/example", content=b"raw payload", cast_to=httpx2.Response)
```